**Q: I'm going through the Flourish Connector's tools for Claude. Which ones are named for looking things up, as opposed to making or changing a chart?**

Five of the ten tools on the Flourish Connector's Claude marketplace listing have "list" or "get" in their names. The two list tools are `flourish_list_templates` and `flourish_list_visualisations`. The three get tools are `flourish_get_template_details`, `flourish_get_visualisation_data` and `flourish_get_visualisation_settings`. Sorted by subject instead, two of the five names refer to templates (one list tool and one get tool), and three refer to visualisations: the list of them, their data and their settings. The listing gives these tools by name only.